Writing a go-live checklist for a farm cooperative's grain-pricing MCP server, a developer needs a row that defines "failed". The server reaches claude.ai through a Claude Enterprise MCP tunnel deployed with Docker Compose, and the verdict comes from the log of the stack's proxy, `mcp-proxy`. After a member asks Claude to use one of the connector's tools, run this within 2 minutes:

```bash
docker compose logs --since 2m mcp-proxy | grep "request completed"
```

Look for the connector's hostname in `request_host`. The test has failed in two cases:

- No line appears for the call.
- The call's line has a `status` other than `200` or `202`.

A `401` logged before the member signed in is normal and doesn't count as a failure. In both failing cases, the next step is to find where the request failed.